**The `/` key in Claude Code's vim NORMAL mode**

`/` opens reverse history search when pressed in NORMAL mode of Claude Code's vim editor mode. It does the same thing as `Ctrl+R`, which searches previous commands interactively, and it does not bring up the command menu. The empty search prompt shows a hint for reaching that menu instead: press `Esc`, then `i`, then `/`.